**Q: Could someone paste a full curl command for archiving a Claude Managed Agents memory store on Amazon Bedrock? I can't work out what JSON I'm supposed to send.**

You send none; this call to the beta endpoint has no request body. The store's ID (`memstore_...`) in the path tells the API what to archive:

```bash
curl https://bedrock.$AWS_REGION.amazonaws.com/anthropic/v1/memory_stores/$MEMORY_STORE_ID/archive \
    -X POST \
    -H 'anthropic-version: 2026-10-21' \
    -H 'anthropic-beta: managed-agents-2026-04-01' \
    --aws-sigv4 "aws:amz:$AWS_REGION:bedrock" \
    --user "$AWS_ACCESS_KEY_ID:$AWS_SECRET_ACCESS_KEY" \
    -H "x-amz-security-token: $AWS_SESSION_TOKEN"
```

Set `AWS_REGION`, `MEMORY_STORE_ID`, `AWS_ACCESS_KEY_ID`, `AWS_SECRET_ACCESS_KEY` and `AWS_SESSION_TOKEN` first. Double-check `MEMORY_STORE_ID` before running it, since archiving can't be undone. Running the command on a store that is already archived returns that store unchanged.